Message threads (beta, Claude Messages API) keep a temporary server copy of a conversation, but your application remains the source of truth. Neither a create response nor a continue response reports whether the API stored the turn. That becomes known only when the next continue request is sent. Store every message yourself, and build the replay path, which resends the full conversation in a new create request, from the beginning of the project.